To fill a city events calendar, Claude browses venue listings and then calls the developer's own `add_event` function. After one rejection about a missing label on a reply, the developer stamped that label onto every reply. Now the calendar-writing calls fail instead.

The label is `toolset_name`, and for the browser use tool (`browser_toolset_20260801`) the Claude API checks it both ways. A `tool_result` answering a member call, such as `read_page` or `screenshot`, must include exactly `"toolset_name": "browser"`; leaving it out or using another value fails. A result for a call that was not a member call, like `add_event`, must not include `toolset_name` at all. Either slip returns `invalid_request_error` before Claude runs.

The reply builder needs a branch: add the field for browser members, on successes and on `is_error: true` results alike, and leave it off results for the custom function.